An adjunct instructor has a tidy chapter that Claude typeset in LaTeX from her handwritten notes. It looks professional, yet her students skim straight past the important ideas and never stop to check whether they followed.

She doesn't have to start over. A follow-up prompt in the same Claude conversation can add design elements beyond the basics, such as margin notes, visual hierarchies and call-out boxes. Claude applies design thinking to make the content more functional and engaging. She could send:

```
Add margin notes with key insights, a visual table of contents at the chapter start, and use different shading for 'Quick Check' boxes where students can test understanding before moving forward.
```

The prompt names each element she wants, including the self-test boxes her students were missing.